**No separate session appears after duplicating a conversation**

Hannah supports a team of developers who use Claude Code. One of them reports that duplicating his conversation no longer produces a separate job he can open later, although the same command does so on a colleague's machine.

The command is `/fork`, and its behavior depends on agent view, the research preview screen (`claude agents`) that manages background sessions. With agent view available, `/fork` copies the current conversation into a new background session that has its own row while the original keeps running. When agent view is turned off, `/fork` starts a forked subagent instead of copying the session. Hannah should therefore check whether agent view is turned off in the developer's setup, because that would account for the difference between the two machines.